**Which key reads Security posture results?**

*I'm new to Anthropic's Compliance API. We have a parent organization with several linked organizations. Do I need a separate key for each one to read its Security posture results?*

Not if you use a key for the parent organization. The Security posture results endpoint takes a Compliance Access Key that covers the organization being read, and a parent organization's key can name any linked organization in the request path. A key issued for a single organization is narrower: it can name only that organization.

Coverage is one requirement and scope is the other. The key must hold `read:compliance_org_data` or `read:org_audit`, and either scope is enough to call the endpoint. Even with a parent key, each request still reads one organization.